**EFS workspace changes: three refusals, three fixes**

Enterprise Frontier Safeguards (EFS) workspace changes are refused by Anthropic in these situations:

| Refused change | Fix |
| --- | --- |
| Turning on EFS or turning off Anthropic Human Review with the Compliance API off | Turn on the Compliance API. |
| Either of those changes on the Default Workspace | Use any workspace except the Default Workspace. |
| Attaching a bucket or key while Human Review is on | Send one Admin API request that sets both storage fields, attaching the bucket and turning off Human Review. |